**I've seen callback interfaces with separate "error" and "done" methods. What's the equivalent when auto-paginating batches on Anthropic's async Java client?**

One method covers both outcomes. In the Anthropic Java SDK you subscribe with an `AsyncStreamResponse.Handler`, whose `onNext(MessageBatch batch)` receives each item and whose `onComplete(Optional<Throwable> error)` reports the ending. A present `error` means that pagination failed, and an empty one means that no items remain.

```java
CompletableFuture<BatchListPageAsync> pageFuture = client.async().messages().batches().list();

pageFuture.thenAccept(page -> page.autoPager().subscribe(new AsyncStreamResponse.Handler<>() {
    @Override
    public void onNext(MessageBatch batch) {
        IO.println(batch);
    }

    @Override
    public void onComplete(Optional<Throwable> error) {
        if (error.isPresent()) {
            throw new RuntimeException(error.get());
        } else {
            IO.println("All batches listed");
        }
    }
}));
```

Import `AsyncStreamResponse` from `com.anthropic.core.http`.